**Detecting completion when workflow runs are involved**

An application that wants to know whether a Claude Managed Agents session has finished its work must consider more than the session status. A workflow run can remain open at a time when the agent itself is only waiting for input. The session then reports `idle`, the same value that it reports after completing its work, so the status cannot separate the two cases. Managed Agents is a beta feature (header `managed-agents-2026-04-01`).